Scope decides which rate limit list to request from the Claude Admin API. A capacity review of the entire organization reads `GET /v1/organizations/rate_limits`, and a review of a single workspace reads `GET /v1/organizations/workspaces/{id}/rate_limits`. Page through either list like any other list endpoint. In the `ant` CLI, the workspace-level command is `ant beta:organization:workspaces:rate-limits list`, and the organization-level one is `ant beta:organization:rate-limits list`.

```bash
curl https://api.anthropic.com/v1/organizations/rate_limits \
  -H "x-api-key: $ANTHROPIC_API_KEY" \
  -H "anthropic-version: 2026-10-21"
```